A founder building software for community theaters wants reference cases to compare her Claude features against, since "how open is it?" feels vague. Four typical offerings on Claude Platform mark out the range between promptable (open-ended instructions and output) and non-promptable (either or both reliably limited).

- **Coding assistant, promptable:** people request anything and receive the code Claude writes.
- **Meeting recap, non-promptable:** the instructions are limited, because the builder writes them and people receive a summary.
- **Shopping assistant, non-promptable:** the output is limited, because people ask in their own words but see only the builder's listings.
- **Fraud check, non-promptable:** both are limited, because people make a purchase and see "approved" or "declined."

Her one-click rehearsal-notes summary resembles the recap, and her ask-anything helper resembles the coding assistant. A limit counts only if her product enforces it.